Curious about how a fix was produced, a DevOps engineer goes looking for the temporary workspaces after the run and finds none. In the Claude Security plugin for Claude Code, the script `patch_artifacts.py` finishes a fix run by removing the whole patch working ground, the area under the report directory where patches were prepared.

The removal happens in order. Every scratch workspace (`scratch-F<n>`) goes first. Next is the `patch-<ts>` directory itself, with the working record `patches.json`, the prepared `findings/` and the raw diffs. Last is the `.claude-security-run/` directory above it, which is removed only when nothing else remains in it. A fix run therefore leaves only the `patches/` products behind, and the engineer should read those patches, notes, index and records instead.